`fdis_`, `svac_`, `wrkspc_` and `fdrl_` are the tagged ID prefixes in Anthropic's example for the Claude API's beta Create Federation Rule endpoint (`POST /v1/organizations/federation_rules`). `fdis_` marks a federation issuer and appears in `issuer_id`. `svac_` marks a service account and appears in `target.service_account_id`. `wrkspc_` marks a workspace and appears in `workspace_id`. `fdrl_` marks the federation rule that was created and appears in the response's `id`, as in `fdrl_01SDCCSbTxrXDpWc1phhtcfK`.